**Stripping `Authorization` on the self-hosted Agent Proxy**

Stripping `Authorization` tells Claude Code's self-hosted Agent Proxy to remove that header from every request it decrypts. A saved credential that sets `Authorization` is unaffected: the proxy still adds it. The setting has a requirement for runners, the pods, VMs, or containers that register with Anthropic and take sessions. Once `Authorization` is stripped, runners need to register directly.